Devraj has a free afternoon and wants to fix something in the Model Context Protocol (MCP) SDK his company depends on. His usual method is to open issues one by one and read every thread to see whether the problem is understood well enough to begin coding, which eats most of the afternoon.

MCP SDK repositories must use a common set of issue status labels under the SDK tier rules, and one of them answers his question directly. `ready for work` marks an issue that has enough information to start. Because every repository uses this exact label name, Devraj can look for issues carrying `ready for work` and pass over those labeled `needs repro` (insufficient information to reproduce) or `needs confirmation` (unclear if still relevant).